**Anthropic Python SDK 0.3.14: 408 retries and `retry-after` dates**

Version 0.3.14 of the Anthropic Python SDK (anthropic-sdk-python) was released on 2023-10-11 with two retry features. The client began retrying when it received a 408 Request Timeout response. It also began handling a `retry-after` header written in a date format. That HTTP header is how a server tells a client when to try a request again.